Elena, a mobile developer, notices a typo in her message and stops Claude while Claude Code is in the middle of summarizing the conversation to free space. The turn immediately ends with `Prompt is too long`, and she worries that the interruption damaged her session.

It did not. When this error appears right after you stop Claude during compaction, the conversation is unchanged and still large enough to need compacting. Elena should run the command herself and then send her message again:

```text
/compact
```

The behavior is tied to older versions: before v2.1.304, stopping at that moment could end the turn with this error. Updating Claude Code to v2.1.304 or later keeps it from recurring.